**Two shapes of hookify rule compared**

A rule for the hookify plugin (anthropics/claude-plugins-official) is a markdown file with YAML frontmatter and a message body. The quick reference in the writing-hookify-rules skill shows two shapes.

The minimum viable rule needs `name`, `enabled: true`, `event` and one regex `pattern`, with the warning text below the frontmatter:

```markdown
---
name: my-rule
enabled: true
event: bash
pattern: dangerous_command
---

Warning message here
```

The rule with conditions swaps the top-level `pattern` for a `conditions` list. Every entry supplies `field`, `operator` and `pattern`, and all entries must match for the rule to trigger:

```markdown
---
name: my-rule
enabled: true
event: file
conditions:
  - field: file_path
    operator: regex_match
    pattern: \.ts$
  - field: new_text
    operator: contains
    pattern: any
---

Warning message
```

Note the `\.` in `\.ts$`. In a regex most characters match themselves, but a bare dot means any character, so a literal dot must be escaped; literal parentheses become `\(` and `\)` and literal brackets `\[` and `\]` in the same way.

Both shapes declare one of five events: `bash` (Bash commands), `file` (file edits), `stop` (completion checks), `prompt` (user input) or `all` (all events). Only the conditions shape chooses a field and operator. Fields depend on the event: `command` for bash, `user_prompt` for prompt, and `file_path`, `new_text`, `old_text` or `content` for file. The six operators are `regex_match`, `contains`, `equals`, `not_contains`, `starts_with` and `ends_with`.

For complete rules to study, the plugin includes three in `${CLAUDE_PLUGIN_ROOT}/examples/`: `dangerous-rm.local.md` blocks dangerous rm commands, `console-log-warning.local.md` warns about console.log, and `sensitive-files-warning.local.md` warns about editing .env files.